**Settle the mapping before anyone clicks approve**

During approval of a Linked billing app (beta, Claude API), the organization to be billed is whichever one the customer selects. A developer can't assume the answer, so the preparation is to learn how the customer's teams are spread across Claude organizations and assign user profiles, the developer's customer records, before linking anyone. Should the customer pick an organization that a different profile of the developer's already links to, the approval is refused with `user_profile_already_linked`.